**Staff suddenly have to log in again and again**

After Leilani, a school district's systems administrator, wrote out the list of permissions that the desktop app requests at login, teachers began complaining that they are sent back to the sign-in page whenever their token runs out.

In Claude Desktop on third-party (3P), the `scopes` attribute of the `inferenceGatewayOidc` object is a space-separated string. When it is unset, the browser sign-in requests `openid profile email offline_access`. Leilani set her own value and uses ID-token mode, the default `bearerTokenType` of `id_token`. In that mode `offline_access` is not added to scopes that you set, so users sign in again each time the token expires. She includes it herself:

```
scopes: "openid profile email offline_access"
```

The `inferenceGatewayOidc` key is deprecated in favor of `inferenceIdpOidc`, yet it keeps working with no end date set.